Locating content on a Model Context Protocol server without having to list each resource and read it is the purpose of a planned investigation by the Filesystems Working Group. The idea is for the server itself to evaluate searches and glob matches, and the charter names the topic server-side search. It would extend past the mechanism that already exists for telling a client which URIs a server accepts, which MCP calls resource templates.